**We're switching our self-hosted Claude Managed Agents server away from Bedrock. Can I leave the old Bedrock settings in place in case we go back?**

Remove any that are labeled `bedrock` only. A label of that kind means that the setting works only with that provider, store, or secret manager, and the server doesn't start if you set it while a different one is in use.

Two other labels in the settings tables restrict where a setting can live:

- **File only:** the setting has no environment variable, so the YAML settings file is the place to set it.
- **Environment only:** the server doesn't start if the setting is in the file, so it has to come from the environment.